A plant controller looks at a proposed sequence for making a part and cannot find any time figures. He asks why the steps are spelled out while the hours are missing.

In the geometry estimate contract of the claude-for-manufacturing plugin (anthropics/claude-plugins-official), the required `operations` list is the plant's proposed way to make the part. It is confirmed at Gate 3, where the estimator rules on the estimate, and only then derived into hours by `quote-build`. The contract's reason is that hours from an unconfirmed model are "a guess with a decimal point."

Each operation carries `op_seq`, `description`, `machine_class`, `setup_seq`, `features` (which feature rows it cuts), a boolean `outside_process`, `assumptions` (a list of strings) and `source_ref`. The `setup_seq` value is null for an operation that takes place off the machine.